How far should the criterion weights be moved when testing whether a trade study's ranking is stable? Only as far as a reasonable reviewer would realistically entertain, with no need to cover every combination that arithmetic allows. This bounded span is called the plausible range, and it is the range over which the trade-study-report skill, in the Claude for Manufacturing plugin, directs Claude to vary the weights during a sensitivity analysis.